`StopReasonRefusal`, written `anthropic.StopReasonRefusal` in code, is the stop reason that the Claude Go SDK reports when a Claude API request has been declined. A response with this stop reason also includes `StopDetails`, a structured object describing the refusal. Its `Category` field labels the kind of refusal and its `Explanation` field carries the explanation. In the handler below, `resp` is the message response returned by `client.Messages.New`.

```go
if resp.StopReason == anthropic.StopReasonRefusal {
    fmt.Println(resp.StopDetails.Category, resp.StopDetails.Explanation)
}
```